A URL policy, one of the checks that the beta browser toolset of the Anthropic SDKs runs for `navigate`, is an option on the driver. That stays true in Anthropic's example loop that doesn't use the tool runner: the policy is supplied when the example driver `MyBrowser` is constructed, before any request goes to Claude.

```python
MyBrowser(backend, url_policy=url_policy)
```

```typescript
new MyBrowser(backend, { urlPolicy })
```